An escape-room chain is about to let Claude check puzzle resets on an internal server. First, its developer wants one Python call proving that Claude can use a tool on a test server named `echo` inside the same network.

An active MCP tunnel on Claude Platform (research preview) exposes that private Model Context Protocol (MCP) server at a tunnel hostname. The call goes through the beta Messages endpoint, here with `claude-opus-5-6`:

```python
client = anthropic.Anthropic()

response = client.beta.messages.create(
    model="claude-opus-5-6",
    max_tokens=1000,
    messages=[{"role": "user", "content": "Use the hello tool to greet tunnel."}],
    mcp_servers=[
        {
            "type": "url",
            "url": "https://echo.YOUR_TUNNEL_DOMAIN_HERE/mcp",
            "name": "echo",
        }
    ],
    tools=[{"type": "mcp_toolset", "mcp_server_name": "echo"}],
    betas=["mcp-client-2025-11-20"],
)

print(response)
```

`mcp_servers` gives the server's address and name, the `mcp_toolset` entry in `tools` refers to that name, and `betas` carries the MCP connector beta. The developer replaces `YOUR_TUNNEL_DOMAIN_HERE` and runs the script with credentials for the tunnel's workspace.